Encrypted, readable, or absent are the three states that prompt and response text can be in across the data stored under Anthropic's Enterprise Frontier Safeguards beta. The encrypted version, stored together with model reasoning, is Sealed Safety Data. The version people on your team can open and read is the Transcript. The category that leaves that text out entirely is Safety Correspondence, meaning Safety Cases, Safety Notices, and Safety Case Responses.